**Q: Which setting tells me where a Claude Tag Slack channel's guest policy came from in Terraform?**

Read `sources.guest_policy` on the `anthropic_beta_claude_tag_slack_channel` data source, which belongs to the Anthropic Terraform provider (`anthropics/anthropic`, in public beta). The `guest_policy` setting covers what Claude does in a channel while a Slack guest is in it, and this read-only block names the settings level that the value comes from. It has six nested attributes: `default`, `slack_channel`, `slack_default`, `slack_grid_channel`, `slack_parent_channel` and `slack_workspace`.

Set `include_inherited` to `true` to have `settings` hold what applies in the channel once the levels above it are taken into account:

```hcl
data "anthropic_beta_claude_tag_slack_channel" "example" {
  find_one_by = {
    slack_workspace_id = "T0123ABCD"
    slack_channel_id   = "C0456EFGH"
  }
  include_inherited = true
}
```